**Newbie question: is the `fallbacks` field required to recover from a Claude refusal, or can plain app logic cover it?**

Plain application code is enough. The pattern has three steps:

1. Detect that the Claude API response is a refusal, meaning the model declined the request.
2. Send the request again with `model` set to a second model's ID on your platform.
3. Route the remaining turns of that conversation to the second model.

A retry without a fallback credit token can go to any model. A retry that redeems credit must target a permitted fallback of the model you requested, such as `claude-opus-4-8` for Claude Opus 5. The second model validates your retry like any other request, so review model-dependent fields such as `thinking`, `speed` and `output_config.effort`.